**Success from destroy doesn't guarantee that memory data is gone**

If anyone archived a Claude Managed Agents memory store earlier, tearing down your configuration won't delete it. Archiving takes the store out of the Anthropic Terraform provider's management, so `terraform destroy` finishes without error while the store and its remaining documents persist. Deleting them calls for the API rather than Terraform. The delete needs the store's ID, which you obtain by listing stores with `include_archived`.